The day after HIPAA was enabled for her health insurer's Claude Enterprise organization, an IT administrator drafts an announcement telling claims staff that they can now use member health data anywhere in Claude. That announcement would be wrong.

Enabling HIPAA doesn't bring every feature under the Business Associate Agreement (BAA). Each feature falls into one of three categories: covered by the BAA, available but not covered, or disabled. The middle category is the one to watch, because staff can still use such a feature even though the BAA doesn't extend to it. Protected health information (PHI) should only be processed through covered features. The administrator should look up every feature's status in the Implementation Guide for HIPAA Entities on the Anthropic Trust Center, configure the workspace accordingly, and tell staff which features are covered.